**We built an eval for our Claude-powered product and it passed review. I figured it's finished now and we just rerun it forever?**

Treat it as a living suite instead. Three kinds of upkeep apply. When production reveals a new failure mode, turn it into a case. When items become saturated, meaning they have hit the ceiling and no longer separate the systems being compared, harden them. When the judge that scores outputs drifts, re-calibrate it.

This practice is worth adopting whatever an audit of the eval found, so a clean review doesn't exempt your suite. If you audit evals for other teams, it is also a standing suggestion to include alongside your specific findings.